**Approvals in Rockhopper MCP: view only, or can I act on them?**

You can act on them. Rockhopper MCP, which connects files enrolled in a Rockhopper workspace to an AI assistant, lets you request, approve or cancel a review without leaving your workflow. Each of these actions applies to a specific version of a file. The Claude marketplace listing includes four review tools:

- `create_review_request`
- `approve_review`
- `cancel_review`
- `get_reviews`

The first three names match the request, approve and cancel actions. Approval status is also among the things the assistant can pull about a file, alongside its latest version and change history.